An IT manager keeps a spreadsheet recording which AI models sit underneath each tool her company is considering, and one row, for a meeting notes product, is still blank. For Circleback, Anthropic's customer case study supplies the entry: two models, Claude Haiku 3.5 and Claude Sonnet 4. At the time of that case study, Circleback integrated both throughout its platform to power what it calls comprehensive meeting intelligence, the work of turning conversations into structured, actionable insights. The pairing describes Circleback's setup when the case study was written, so the spreadsheet row should carry that qualification alongside the two model names.